**A session saved in a subfolder doesn't appear**

Suppose a session was saved for a subfolder of a project on an SSH host, and the user later picks the project's top folder in Claude Desktop. That session won't be listed, and the user may see `No Claude Code sessions found in this folder on the host.` if nothing else matches. Only two places count: the picked folder's real path and its Claude Code worktrees. That scope is a property of the `/resume` list in SSH remote sessions.